Which value identifies the project: `acme-claude-storage` or `123456789012`? A developer at a recipe and meal-planning app has both open in separate tabs while filling in a request that tells Anthropic where a new Google Cloud Storage bucket will live. The readable name looks like the natural choice.

The number is the right one. For customer-owned storage in Enterprise Frontier Safeguards (beta), registering a bucket with the Admin API creates an External Storage, Anthropic's record of the bucket. Its `provider_config.project_number` must hold the Google Cloud project's number, written as a string, and Anthropic refuses a project ID there. `provider_config.type` is `gcp`. In the Python SDK, the argument passed to `client.beta.organization.external_storage.create` looks like this:

```python
provider_config={
    "type": "gcp",
    "project_number": "123456789012",
    "bucket_name": "acme-claude-retention",
    "region": "us-east5",
}
```

The quotation marks around the digits are what make the value a string.